`using var` and `await using` handle disposal in the C# pattern that saves a Claude Files API file as `output.csv`. The download response is declared with `using var`, while the response stream and the target `FileStream` are declared with `await using`. `CopyToAsync` then transfers the content. The program imports only `System.IO` and `Anthropic`, and it runs on Anthropic C# SDK 12.41.0 or later with no beta header.

```csharp
using System.IO;
using Anthropic;

AnthropicClient client = new();

using var download = await client.Files.Download("file_011CNha8iCJcU1wXNR6q4V8w");
await using Stream body = await download.ReadAsStream();
await using FileStream target = File.Create("output.csv");
await body.CopyToAsync(target);
```